**Tying a token to its intended audience**

Binding a token to the audience it is meant for is a critical security benefit in Model Context Protocol (MCP) authorization, though it depends on the authorization server supporting the feature. So that adoption is possible both now and later, version 2026-07-28 of the MCP specification puts an obligation on every client. Both the authorization request and the token request that a client sends MUST carry one particular parameter. That parameter is `resource`, and the standard behind it is RFC 8707, Resource Indicators.